**`MAX_TOTAL_SUBTASKS` already limits my subagents in the orchestration mode example, so my quota is protected, isn't it?**

Not across a session. In the Python example for the Claude API with `claude-opus-5-6`, `MAX_TOTAL_SUBTASKS` limits how many subtasks the model may queue in one call to the Workflow tool, which launches parallel subagents. `MAX_CONCURRENT` limits how many run simultaneously. Neither constant counts subagents over multiple Workflow calls.

A production harness typically adds budget enforcement for this. It keeps a running total of subagents launched during the whole session and refuses to go past a hard cap, so that a runaway plan cannot use up your quota.